**Q: I have a classic GitHub token on my own account, and I'm an org admin. Fine to save that for Claude Code sessions behind the self-hosted Agent Proxy?**

Don't save that one. For GitHub access through the self-hosted Agent Proxy (public beta), the token should have no admin rights, because sessions can use whatever a saved credential can reach.

Save a fine-grained token or a GitHub App token without administration permissions. If you do save a classic token, it should come from a bot account that isn't a repository admin, an organization admin, or a site admin. Your token fails that test, since it belongs to an organization admin.